Stepping through a tool conversation one message at a time gives Ruby code a point between requests where it can inspect or edit tool results. The pattern wraps `message = runner.next_message` in `loop do` and stops on either of two conditions:

```ruby
loop do
  message = runner.next_message
  break unless message
  # inspect or modify runner.params[:messages].last here
  break if message.stop_reason != :tool_use
end
```

The `runner` comes from the Claude Ruby SDK's beta method `client.beta.messages.tool_runner`. For Claude Opus 5.6 and a developer-defined search tool, it is called with `model: Anthropic::Model::CLAUDE_OPUS_5_6`, `max_tokens: 1024`, `tools: [SearchDocuments.new]` and a `messages:` array.